# Rollout note: object entries in `disabledBuiltinTools`

**Scope.** This note covers Claude Desktop on third-party (3P) fleets that want to remove Web Search or Web Fetch from only the Claude tab or only Code sessions. That is done with object entries that carry `surfaces` in `disabledBuiltinTools`.

**Order of work.** Update devices first and add objects second. Claude Desktop reads objects from 19.9903.0 on. A device on an earlier version skips the object, which leaves the tool on across the whole app.

**Guard against stragglers.** A list made up only of objects causes a version before 19.9903.0 to turn off every built-in tool. One plain name prevents that, and `mcp__none__none` is the harmless choice since no tool has that name. Administrators who use the in-app configuration window get this handled for them: they pick **Everywhere**, **Claude only** or **Code only** from the menu on the `WebSearch` or `WebFetch` row under **Disabled built-in tools**, and the window inserts `mcp__none__none` when the list needs it.

**Claude Code in a terminal.** Where developers sign in to the Enterprise Admin Console organization from Claude Code, versions 2.1.358 and earlier in a terminal ignore every object. To remove the tool for them, list its plain name, and accept that this removes the tool everywhere rather than in one part of the app.

**Single-site objects and the gateway.** A Web Fetch block on one site can be confined to Code sessions, again with a plain name beside it:

```json
[{ "tool": "WebFetch(domain:example.com)", "surfaces": ["code"] }, "mcp__none__none"]
```

Keep that object out of any Claude apps gateway configuration. The gateway doesn't start when its configuration contains one.